**Can I show live output from a `SessionStart` hook, or is the stream silent until startup is done? I use `startup()` in the TypeScript Agent SDK.**

You can show it live. Claude Code puts `SDKHookStartedMessage`, `SDKHookProgressMessage` and `SDKHookResponseMessage`, which mark a hook starting, running and finishing, onto the message stream immediately. That holds even while a `SessionStart` or `Setup` hook is still executing during session startup.

Your use of `startup()` adds a condition: the messages reach your code only once you call `.query()` and iterate the result.

Check your version too. Claude Code v2.1.169 through v2.1.203 held these messages until the `SessionStart` or `Setup` hook completed and then sent them in one batch, and v2.1.204 restored live delivery.